**The GitLab merge request badge in Claude Code**

The GitLab merge request badge is an indicator that Claude Code 2.1.234 added to the footer and statusline. It appears in repos that have a GitLab remote and an authenticated glab CLI, and it shows `MR !N` with draft, pending and green states. One release earlier, Claude Code 2.1.233 had added support for GitLab merge request URLs to the `--worktree` flag and to the `claude agents` view, where merge requests display as `!N`.